An independent trader with a Clear Street account is tired of copying numbers into a chat by hand. She wants to ask Claude about her holdings and the market together, without pasting in balances and prices each time.

The Clear Street plugin in the Claude marketplace addresses this. According to its listing, Clear Street MCP (the name the listing uses for what the plugin provides) lets users access their Clear Street account information, such as balances, positions, orders, trades and portfolio history. The listing says it also supplies real-time market data and finance news. Her own account details and current market information are therefore available through the same plugin. She adds it from claude.com/marketplace/plugins/clearstreet with the "Add to Claude" button.